A QA engineer building a helper agent for her team's Claude Code plugin has written two instructions: "Analyze the code" and "Create tests". A colleague reading them asks which tools the agent should use and where the tests should go.

Plugin-dev's system prompt design guide asks for actionable instructions, meaning concrete steps, and uses her two lines as the weak versions:

```
✅ Read the file using the Read tool, then search for patterns using Grep
❌ Analyze the code

✅ Generate test file at test/path/to/file.test.ts
❌ Create tests
```

The first replacement names the tools and their order: Read to open the file, then Grep to search for patterns. The second names the exact place the output belongs. She rewrites her prompt the same way, putting her project's own test path where the guide shows `test/path/to/file.test.ts`.